**Q: I've been storing only `call_id` for each Zoom Phone call. The Zoom plugin's guidance treats that as the one identifier to keep, doesn't it?**

It lists three. The `build-zoom-phone-integration` skill, the Zoom Phone reference in the partner-built Zoom plugin in Anthropic's knowledge-work-plugins repository, says to persist call identifiers and correlate records, and it names `call_id`, `call_history_uuid` and `call_element_id`. That is step five of its common lifecycle pattern. Step six follows directly: apply migration-safe data mapping (v1 -> v2 -> v3) and handle renamed fields. The skill's quick links include `references/deprecations-and-migrations.md`, and one of its scenarios is migrating call analytics from legacy call logs to call history/call elements.